Developers who would rather not supply machines for an agent's tool execution can leave that part to Anthropic. In Claude Managed Agents, a session's tools and code can run inside Linux containers that are isolated and that live on Anthropic-managed infrastructure. These containers are called cloud sandboxes. The operating system inside them is Linux, and the party managing the underlying infrastructure is Anthropic.